**Glossary of tool-call and approval terms in Claude Managed Agents streams (Python)**

**`agent.custom_tool_use`.** The event for an invocation of a custom tool. `event.name` identifies the tool, and `event.input` holds its arguments, which `json.dumps(event.input)` serializes.

**`always_ask` and `auto`.** Two permission policies under which a tool call can pause. `always_ask` pauses the call for approval. `auto` pauses it when no determination was reached.

**`approve(event)`.** A sample name for a function that the developer writes. It makes the decision on a paused call, either by asking a person or by applying a rule of the developer's choosing. When nobody is watching the run, it should deny.

**`evaluated_permission`.** A field on tool events that directs the client. The value `"ask"` on `agent.tool_use` or `agent.mcp_tool_use` marks a call that is held until the client decides. On `agent.custom_tool_use`, the field settles whether the client runs the tool.

**`requires_action`.** A value of `stop_reason.type` on a `session.status_idle` event. It says that the session is waiting on the client, so the event loop keeps streaming. An idle event with any other stop reason lets the loop break.

**`user.tool_confirmation`.** The event that a client sends to resolve a paused call. `tool_use_id` takes the `id` of the paused event, and `result` takes `"allow"` or `"deny"`, with `"deny"` as the answer for unattended runs.

```python
client.beta.sessions.events.send(
    session_id=session.id,
    events=[{
        "type": "user.tool_confirmation",
        "tool_use_id": event.id,
        "result": "allow" if approve(event) else "deny",
    }],
)
```

In this snippet, `client` is an `anthropic.Anthropic()` instance, `session` is the running session, and `event` is the paused tool event read from the stream.